**Prompting for a second opinion on a migration plan**

A coding agent on the Claude API should sometimes check its approach with a stronger model before changing a database schema. With the beta advisor tool and an executor (request `model`) of Claude Opus 5.6 or 5.5, Claude Sonnet 5.6 or 5.5, Claude Fable 5.2 or 5.1, or Claude Mythos 5.2 or 5.1, the wish for a consultation goes into the prompt:

```json
{"role": "user", "content": "Consult the advisor on your migration plan first, then write the migration."}
```

Wording is the available lever because all eight of these models reject forced `tool_choice`.